`modelUsage` on `SDKResultMessage`, the final result message in the TypeScript Agent SDK, gives per-model totals keyed by model name. It covers every model call made through the query pipeline during the `query()` call: the main loop, subagents, and internal calls such as compaction and Workflow agents. Some helper calls outside that pipeline, such as token-counting requests, are excluded.

```typescript
modelUsage: { [modelName: string]: ModelUsage };
```